**Two tokens, two lifetimes: WIF in GitHub Actions**

A GitHub Actions job that authenticates to the Claude API through Workload Identity Federation (WIF) handles two separate credentials, and each has its own clock.

The first is the identity token, a JWT signed by GitHub that describes the workflow run. It expires roughly 5 minutes after GitHub issues it. The endpoint that hands these tokens out, exposed to the job as `ACTIONS_ID_TOKEN_REQUEST_URL`, lasts longer: it remains valid until the job ends, so a new JWT can be requested whenever one is needed.

The second is the Anthropic access token, which is what actually authorizes Claude API calls. A successful exchange of the JWT yields an `access_token` with the prefix `sk-ant-oat01-`, together with `expires_in`, its lifetime counted in seconds.

An Anthropic SDK client built with no credentials connects the two when the job has the WIF environment variables set. It loads the JWT from the path in `ANTHROPIC_IDENTITY_TOKEN_FILE`, performs the exchange on the first request, and keeps the access token in a cache. Before that token runs out, the client refreshes it automatically, and every refresh reads the file again.

That reread matters for long jobs. When a job outlasts the Anthropic token's lifetime, the file may by then hold a JWT older than 5 minutes. The job should therefore repeat the step that fetches the JWT at intervals, or run it inside a background loop, so the file is current whenever the SDK comes back to it.